# Exercises: predict what happens to the replayed reasoning

In each case a Claude API client resends a conversation with its `thinking` blocks. The *model check* tests whether the receiving model reads a block, and the *prefix check* tests whether the history before it is intact.

**1. A conversation with Claude Opus 5.5 thinking moves to Claude Haiku 5.5, with `prefix_mismatch_behavior` set to `"error"`.**
The response is 200, and the blocks are dropped as `model_binding_mismatch`; `"drop_block"` would give the same result. Claude Haiku 5.5 treats blocks from Claude Opus 5, Claude Sonnet 5.5 and all Claude Fable and Claude Mythos models the same way. Thinking from Claude Opus 4.8, Claude Sonnet 5, Claude Haiku 4.5 or earlier models would have been kept.

**2. A Claude Sonnet 5.6 conversation moves to Claude Fable 5.2.**
The request succeeds without the Claude Sonnet 5.6 blocks, since Claude Opus 5.6 is the only other model that reads them. Claude Opus 5.6's own blocks have no other reader. Neither rule has been observed directly yet.

**3. The same edited history goes to Claude Fable 5.1 and to Claude Mythos 5.2, each replaying its own blocks, with `prefix_mismatch_behavior` unset.**
Claude Mythos 5.2 returns 400 on any account, as Claude Fable 5.2 would. Claude Fable 5.1 may return 400, but that is not certain. The prefix-check rules are otherwise identical.

**4. An unedited history contains a block produced by another account that is no longer in good standing, and it goes to Claude Opus 5.**
The API can leave the block out and still answer. The same holds for Claude Opus 5.5, Claude Opus 5.6, Claude Sonnet 5.5, Claude Sonnet 5.6, Claude Haiku 5.5 and the Claude Fable and Claude Mythos models. Repairing history edits changes nothing, because the block's origin is the cause.